**You set the binding option and the error didn't go away**

A request to `claude-opus-5-6` keeps failing even after you set `thinking.block_binding.prefix_mismatch_behavior` with the Claude API beta header `thinking-binding-controls-2026-08-01`. Reread the message, since you may have a look-alike that this setting might not fix. Look-alikes mention `budget_tokens`, `temperature` or a prefilled reply, say "cannot be modified", or stop after "Invalid `signature` in `thinking` block". The error the setting addresses is the one whose text includes "The block is bound to a different conversation".